Composition, where one Java class holds others as fields, produces nested JSON in Claude structured outputs. The Claude Java SDK derives the JSON schema from the outer class, and each composed class appears as an inner object under its field name. Here `Composed` composes `A` and `B`:

```java
static class A {
    public String a;
}

static class B {
    public String b;
}

static class Composed {
    public A composedA;
    public B composedB;
}
```

The output has this shape:

```json
{
  "composedA": { "a": "hello" },
  "composedB": { "b": "world" }
}
```